# How to write the MCP side of a two-way Claude Code channel

A Claude Code channel is an MCP server that pushes outside events into a session, and a two-way channel also offers a tool Claude can call to answer. Channels are in research preview, and Team and Enterprise organizations must enable them explicitly. These steps build the MCP half of `webhook.ts`, a TypeScript channel that runs as a Bun script.

**1. Start the file.** The shebang selects Bun, and three import lines pull four names from `@modelcontextprotocol/sdk`.

```ts
#!/usr/bin/env bun
import { Server } from '@modelcontextprotocol/sdk/server/index.js'
import { StdioServerTransport } from '@modelcontextprotocol/sdk/server/stdio.js'
import { ListToolsRequestSchema, CallToolRequestSchema } from '@modelcontextprotocol/sdk/types.js'
```

**2. Construct the server.** Declare the channel capability and `tools: {}`, and use `instructions` to tell Claude how to reply.

```ts
const mcp = new Server(
  { name: 'webhook', version: '0.0.1' },
  {
    capabilities: {
      experimental: { 'claude/channel': {} },
      tools: {},
    },
    instructions: 'Messages arrive as <channel source="webhook" chat_id="...">. Reply with the reply tool, passing the chat_id from the tag.',
  },
)
```

**3. Register two handlers.** The first advertises a `reply` tool with two required strings. The second performs the send and rejects any other tool name. Here `send()` is your own outbound function, such as a POST to a chat platform.

```ts
mcp.setRequestHandler(ListToolsRequestSchema, async () => ({
  tools: [{
    name: 'reply',
    description: 'Send a message back over this channel',
    inputSchema: {
      type: 'object',
      properties: {
        chat_id: { type: 'string', description: 'The conversation to reply in' },
        text: { type: 'string', description: 'The message to send' },
      },
      required: ['chat_id', 'text'],
    },
  }],
}))

mcp.setRequestHandler(CallToolRequestSchema, async req => {
  if (req.params.name === 'reply') {
    const { chat_id, text } = req.params.arguments as { chat_id: string; text: string }
    send(`Reply to ${chat_id}: ${text}`)
    return { content: [{ type: 'text', text: 'sent' }] }
  }
  throw new Error(`unknown tool: ${req.params.name}`)
})
```

**4. Connect.** With both handlers in place, call `await mcp.connect(new StdioServerTransport())`. Claude Code spawns the script as a subprocess and talks to it over stdio.